Two associates at a private equity firm need the same portfolio review updated. One has the presentation open in PowerPoint; the other is working in a chat window and uploads the file. They wonder whether they will get different results.

The deck-refresh skill, from the pitch-agent plugin in Anthropic's anthropics/financial-services repository, works in both places and tells Claude to identify which one it is in before starting. In the PowerPoint add-in the deck is open live, so Claude edits text runs, table cells and chart data directly. In chat the deck is an uploaded file, so Claude regenerates the affected slides with the new values, preserves every other element exactly as it was, and writes the result back to the file.

The skill puts it this way: "the edit mechanism differs, the intent doesn't." In both environments Claude aims for the smallest possible change with existing formatting intact.